`marketplace:read:list_apps:admin` is the granular OAuth scope for List apps in the Zoom Marketplace App API. Per `granular-scopes.md` in the Zoom plugin of Anthropic's knowledge-work-plugins repository, Get API call logs needs `marketplace:read:list_api_logs:admin` and Generate Zoom App Deeplink needs `marketplace:write:app_deeplink:admin`. Other read endpoints list a plain scope as well as its `:admin` form: `marketplace:read:app` for app information, `marketplace:read:list_user_entitlements` for user entitlements, and `marketplace:read:custom_fields` for a user's custom field values.